`latest_version_id` is a read-only String attribute of the `anthropic_beta_skill` data source, part of the Anthropic Terraform provider. It contains the ID of the newest Skill Version, which is what `latest` references resolve to. The attribute is always set, because a Skill holds at least one version.

```terraform
variable "skill_id" {
  type = string
}

data "anthropic_beta_skill" "example" {
  skill_id = var.skill_id
}

output "latest_version" {
  value = data.anthropic_beta_skill.example.latest_version_id
}
```